Rosalind builds a terminal client that drives Claude Code's control protocol directly rather than through the TypeScript Agent SDK's `interrupt()` method. She wants a "stop everything" key that halts the current turn and drops the messages waiting behind it.

She can set `cancel_queued: true` on the `interrupt` control request. Such an interrupt also cancels every message that would otherwise be listed under `still_queued` in the interrupt receipt. The receipt lists their UUIDs under `cancelled` instead, `still_queued` is empty, and none of them run.

Her client should check support first. Claude Code v2.1.219 and later advertises the `interrupt_cancel_queued_v1` capability in `SDKSystemMessage.capabilities`. Older CLIs ignore the field and leave queued messages to run as usual. The `cancelled` list covers only main-thread messages enqueued with a UUID and may include UUIDs her client never sent.